**WebSearch availability by platform**

WebSearch, Claude Code's built-in web search tool, is available on the Claude API, Claude Platform on AWS, Claude Models on Google Cloud (Anthropic managed), and Microsoft Foundry. On Google Cloud's Agent Platform it works with Opus 4, Sonnet 4, Haiku 4.5, and later models. Amazon Bedrock is the exception: WebSearch isn't available there.